A prompt and harness review belongs in every migration to Claude Fable 5.2. The harness is the application code that runs the model, supplies its tools and assembles each request. Anthropic tested instructions and interventions that had been built for earlier models and found three kinds of problems: some made tasks cost more, some produced side effects, and some stopped doing anything. Candidates to reconsider include standing delegation lines, token budgets shown in the prompt, code that edits earlier turns, instructions to think less, writing style rules, and accumulated memory notes.